Searching several company tools with one plain-language question takes four kinds of work: splitting the question into a targeted search per tool, rewriting each search in that tool's own syntax, ordering what comes back by relevance, and coping with ambiguous questions or searches that need a fallback. Anthropic's enterprise-search plugin assigns all four to one skill, which its description sums up as "Query decomposition and multi-source search orchestration." That skill is named search-strategy, and its file in the anthropics/knowledge-work-plugins repository on GitHub is `enterprise-search/skills/search-strategy/SKILL.md`.